A developer who is handling untrusted tool results, guarding a write tool, or deciding what a commerce agent may remember needs to know which safeguards the reference agents in anthropics/commerce-agents enforce in code. Those rules cover third-party content, writes, identity and memory, each tied to its module, and they come with two adversarial-eval rules. They appear in `docs/safety.md` and in a skill of the commerce-builder Claude Code plugin named `commerce-trust-safety`. Questions about merchant staging, guardrails, approval and marketplace posture go to a different skill, `commerce-merchant-operations`.